Last Friday, a developer pasted six blocks of recommended instructions into the system prompt of a grant-application research agent running on Claude Fable 5.2. Token use shifted and the reports read differently, but nothing shows which block caused what, or whether all six were needed.

Prompt additions for Claude Fable 5.2 work the other way around. The developer first runs long agentic tasks and records the behaviors that actually appear, such as stopping early or requesting unneeded approvals. Only those behaviors get a fix. The fixes go in one at a time, and for each one the developer measures two things on the grant agent's own tasks: its effect and its token cost. Each change to the system prompt should start in a new conversation, since on Claude Fable 5.2 resuming a stored conversation after editing `system` can fail the prefix check, which returns a 400 error.